**TLS certificate checks in Claude Code 2.1.347 (breaking change)**

TLS handling in Claude Code became stricter with version 2.1.347 on December 14, 2026, in a breaking change. It began to refuse trusted root and intermediate certificates in two cases: when they are not marked as a certificate authority, and when they are limited to another use. To fix this, reissue the affected certificates and remove the old copies.